**Settings > Workspaces in the Claude Console**

Settings > Workspaces is the Claude Console page where the workspace ID for Claude Models on Google Cloud (Anthropic managed) appears. The ID begins with the prefix `wrkspc_`, and it is the value that goes into `ANTHROPIC_GOOGLE_CLOUD_WORKSPACE_ID` for the platform's beta SDK clients. Some developers can't open the Claude Console. Such a developer has to ask a person who does have Console access to look up the ID and pass it along.